**Can I replay production captures with a key from my personal organization?**

*I'm debugging lost thinking blocks on Claude Fable 5.1 and would like to keep the test spend on my own account. Any valid key should do, right?*

No, the key has to come from the same organization as the capture. The purpose of a preserved-thinking replay on the Claude API is to learn which history edits by your harness invalidate earlier thinking blocks. A capture replayed with another organization's key is not diagnosed, so the run tells you nothing about the harness.

A dedicated API key or a dedicated workspace inside the organization that produced the capture is the ideal setup for the replay.